# Troubleshooting: I can't change How Claude participates

**How Claude participates** is the per-channel setting in Claude Tag (Claude in Slack) that decides when Claude replies to channel messages.

**Symptom: Claude declines a request made in Slack.** You wrote "@Claude respond to messages here even when nobody mentions you", or asked it to respond only when someone @-mentions it, and Claude refused instead of confirming the change.

*Cause.* An Owner or a Claude Tag admin has set **Channel member edits** to **Block**, which can be applied to a channel, a workspace, or all of Slack. Under **Block**, Claude declines this change whoever asks in Slack, and channel members also can't make it on the channel's Configure page.

*Fix.* Ask an Owner or a Claude Tag admin, who can still change the setting in Claude Tag admin settings. A channel manager can also still change it on the Configure page of a channel assigned to them.

**Symptom: the options are missing.** The Configure page, or the channel's page in admin settings, shows "@-mention Claude in this channel to activate" where the options should be.

*Cause 1.* Claude hasn't joined the channel yet. The line stays until it does.

*Cause 2.* The channel is shared across workspaces that all belong to your Claude organization. Claude runs in such a channel with the organization's default settings only, so the line appears there too.

**Symptom: you want Claude off, and no option does that.** Turning Claude off in channels is a different control from **How Claude participates**. An Owner or a Claude Tag admin can use it.